**Resist tuning network settings during a sandbox chart reinstall**

A reinstall can look like a convenient moment to adjust settings, but it doesn't clear out policies that already exist. For that reason, when recovering self-hosted Claude Managed Agents on GKE after the Agent Sandbox `v1alpha1` API is gone, the `egress` and `gke` values in the sandbox values file must not change, with a single exception. Confirm as well that the images match the server's release, through any `image.tag` or `image.references` you set. The exception is `gke.sandboxAPIVersion`, which you remove if the file has it.